**Adding several columns or rows to a Claude Docs table by keyboard**

To insert three columns in a Claude Docs table, add the first from the cell's menu and then press Cmd+Y (Ctrl+Y on Windows) for each additional one; rows repeat the same way. That menu, which also deletes rows and columns, comes up with Shift+F10 from a cell, Fn+Shift+F10 on a Mac laptop, or the Menu key if a Windows keyboard includes it. Pick items with the Up and Down arrows plus Space or Return (Enter on Windows), and leave with Tab or Escape. Screen readers call it "Cell actions."